# What a First Claude Cowork Pilot Is For

Anthropic's guide "Deploying Claude across your organization" starts from an observation about office work. Every function has tasks that are high-volume, information-dense and process-driven, and the guide says this is the shape of work that office agents like Claude Cowork are good at. Its suggested sequence is to start with a pilot, evaluate the results, and scale from there.

The guide describes adoption in levels. At Level 0, people ask Claude questions. At Level 1, they hand Claude a real folder of work and get a finished deliverable back. The getting-started phase has a modest goal, which is to move a handful of people from Level 0 to Level 1. Teams do not build skills or plugins at this stage. They look for the two or three workflows where a Level 1 win is so obvious that the people who experience it will want to encode it.

Good pilot candidates, according to the guide, fall into one or a few of four categories:

1. **High volume, high repetition**, such as meeting prep docs or data pulls.
2. **Information-dense synthesis**, where a person acts as the integration layer between systems, as in pipeline reviews, regulatory monitoring and quarterly financial reports.
3. **Bottleneck-creating work**, such as legal reviews of marketing blogs or creative briefs, where a faster turnaround unblocks everyone downstream.
4. **Expertise-dependent but process-driven work**, such as business reviews, specialized recruiting screens or product briefs.

The fourth category is the one that the guide says pays back the most. Only a team's best people do this work well today, because they have internalized a process that nobody wrote down. Once that process is encoded in a skill, everyone on the team inherits it.